**A Safety Notice came in and the API's `updated_at` for the case moved, but the file in our bucket still has the old value. Is the file stale?**

That's expected, because the two values track different events. In the Safety Cases API (beta, part of the Compliance API), `updated_at` also changes when a Safety Notice, which is a message from Anthropic, names the Safety Case. In a Safety Case file, the version Anthropic can write to your own cloud bucket, `updated_at` changes only when Anthropic writes the file.

Precision differs too. API times carry fractions of a second, as in `2026-11-23T18:42:07.106255Z`, while file times stop at whole seconds. The file's `created_at` can also be slightly earlier than the API's, so an exact-equality check between the two can fail for the same Safety Case.